**Why recent spend lags in the per-user report**

Cost incurred in the last few hours may be missing or partial when a Claude Enterprise organization looks at spend per user. The underlying data is updated on a typical cycle of 4 hours, and each response comes from an export whose time is given in `data_refreshed_at`. This cadence belongs to the legacy endpoint `GET /v1/organizations/analytics/user_cost_report`, known as Get Per-User Cost.